A developer making a gym scheduling assistant connects his agent to an MCP server, a service that exposes tools at a URL. The server requires a login, and he is looking for a spot next to the URL to paste the credential.

Claude Managed Agents keeps authentication out of the agent's `mcp_servers` declaration. Credentials for MCP server URLs are stored in a vault, a separate object that holds them. The session, one run of the agent, attaches vaults through `vault_ids`. With the TypeScript SDK's beta namespace, and a `vault` and `environment` created earlier:

```typescript
const agent = await client.beta.agents.create({
  name: "MCP Agent",
  model: "claude-opus-5-6",
  mcp_servers: [
    { type: "url", name: "my-tools", url: "https://my-mcp-server.example.com/sse" },
  ],
  tools: [{ type: "mcp_toolset", mcp_server_name: "my-tools" }],
});

const session = await client.beta.sessions.create({
  agent: agent.id,
  environment_id: environment.id,
  async_tools: { type: "enabled" },
  vault_ids: [vault.id],
});
```

Because `vault_ids` is an array, a session can attach more than one vault.